**Committing MCP servers to a repository with Claude Code**

Adding MCP (Model Context Protocol) servers to a `.mcp.json` file and committing it to the repository became possible in Claude Code 0.2.50 (April 2, 2025), through a new scope called "project". That name had meant something different before. The older "project" scope was renamed "local" in version 0.2.49, dated the same day, which also changed "global" to "user".